**Choosing endpoints and request shapes for Zoom Scribe**

When deciding which endpoint to call or how to shape a Zoom Scribe request, developers should rely on the AI Services docs and the API Hub inventory. That guidance comes from the Zoom plugin's Scribe samples validation, which gives a narrower role to Zoom's posts `introducing-zoom-ai-services` and `voice-insights-modernize-customer-support-with-scribe`: they help frame scenarios but do not count as authoritative API surface documentation.